The procurement lead at a manufacturing firm receives a request from engineering for an AI code review tool. Her company already has a commitment with Anthropic, and she wants to know whether this purchase can draw on it before she opens a separate budget line.

If the tool is CodeRabbit, it can. CodeRabbit, a code review platform powered by Claude, is available through the Claude Marketplace, and an organization with an existing Anthropic commitment can apply that commitment to the purchase. The condition is that the commitment already exists, as it does at her firm. To proceed, she can use the "Request to buy" option on CodeRabbit's Claude Marketplace listing, which also invites buyers to contact the team to find the right path for their organization.